Keeping all evidence for auditability is part of what one Claude marketplace listing says about its test automation server. That retention accompanies a set of stated capabilities: authoring, coordinating, executing and maintaining automated end-to-end test suites, analyzing failures, and producing custom reporting. The listing says these are available to a user and to the user's coding agents. The server it describes is the mabl MCP server.